The deployment object is what the Claude API returns after you create a scheduled deployment in Claude Managed Agents (beta). Its fields include `id`, `status`, `paused_reason` and `schedule`. Nested in `schedule` are `last_run_at` and `upcoming_runs_at`, the latter already filled with the next fire times so you can confirm the schedule was set correctly.

```json
{
  "id": "depl_01xyz",
  "status": "active",
  "paused_reason": null,
  "schedule": {
    "type": "cron",
    "expression": "0 20 * * 5",
    "timezone": "America/New_York",
    "last_run_at": null,
    "upcoming_runs_at": [
      "2026-05-09T00:00:00Z",
      "2026-05-16T00:00:00Z",
      "2026-05-23T00:00:00Z"
    ]
  }
}
```